Four scope actions are enough for the six Zoom Phone outbound calling endpoints at each level, whether account, site, user or common area. Adding an exception rule takes `write` and deleting one takes `delete`. Changing an exception rule and changing the countries or regions share `update`. Listing exception rules and getting the countries and regions share `read`, so `phone:read:site_outbound_calling_rule:admin` appears beside both site-level read endpoints. The Zoom plugin for Claude records this sharing in its granular OAuth scopes reference, `granular-scopes.md`, in anthropics/knowledge-work-plugins.